Before a board meeting, the maintainer of a food bank's inventory system opens Claude Code and expects Anthropic's ready-made Excel and PowerPoint abilities to be there. They are missing by design. Agent Skills are packages of instructions that Claude loads when relevant, and the pre-built document Skills (PowerPoint, Excel, Word, PDF) are not available in Claude Code.

Claude Code does support custom Skills, so the maintainer can write a directory with a `SKILL.md` describing the food bank's report format and put it in `.claude/skills/`. It also comes bundled with the open-source Claude API skill.

For the pre-built document Skills, the maintainer has two other routes. On claude.ai they are active during document creation with no setup. On the Claude API, `xlsx` or `pptx` goes in `container.skills` as the `skill_id`, alongside its `type`, with the code execution tool included.